# True or false: test yourself on async tools in Claude Managed Agents

Each statement concerns a Claude Managed Agents session with async tools, a beta feature set that uses the header `managed-agents-2026-04-01`.

**1. Turning on async tools means giving up workflow runs or defined outcomes.**
False. Both are supported, along with permission policies, session budgets, subagents and advisors, MCP servers, self-hosted sandboxes, session webhooks, web fetch, scheduled deployments and OpenTelemetry spans. Feature-specific rules still apply.

**2. An existing self-hosted sandbox needs no preparation.**
False. The worker must be updated first.

**3. A client can count on a session webhook for every call.**
False. Webhooks are supported, but a call might get none.

**4. A call that waits on the developer stays open until the developer answers.**
False. The server can close it. One case is a workflow run's thread, where a stop other than the budget fails the thread, ends its scripts and closes its open calls. Another case is the session budget cap: if MCP Tasks (long calls run by an MCP server) are the only calls running on a thread, the server cancels them, ends their scripts and closes those scripts' open calls.

**5. A workflow run's scripts can be ended even when the thread succeeds.**
True. Once the server accepts the thread's result, it ends the thread's scripts and closes their calls. A result sent for one of those calls can return 400 after the thread is archived.

**6. `user.define_outcome` behaves differently depending on session status.**
True. Sent while the session is `running`, it waits until the turn ends, as an outcome evaluation does. Sent at `requires_action`, it gets a 400 error.